**Q: Our ops team spends hours after every outage writing up what happened for customers. Can Claude take any of that on?**

Yes. This is the support incident postmortem use case in Claude Cowork, aimed at operations teams. Claude drafts the customer-facing incident review from the record of your war room, meaning the channel where the incident was handled, so the write-up happens before anyone forgets the details. The draft arrives with the impact quantified, covering how many customers were affected and for how long, and with owners assigned to the remediation work. Your team's job becomes editing that draft and sending it, instead of writing the postmortem from scratch.